On demo day, a comic-book lettering service walks its first test publisher through approving payment for Claude. The approval screen works and the browser comes back, but the server's last step is rejected with `unauthorized_client`. The developer starts rereading the callback code for typos.

The app's setup is the better place to look. Linked billing, a beta Claude Platform OAuth feature for charging Claude API requests to a customer's organization, finishes with a code exchange at `https://auth.claude.com/v1/oauth/token`. When that exchange returns `unauthorized_client`, the usual cause is one of three things:

- The app has no operator service account, the identity its back end uses to send requests.
- The app has no default workspace.
- The workspace is archived.

A wrong redirect URI or verifier, or an expired or reused code, produces `invalid_grant` instead.